`system:serviceaccount:mcp-tunnel:mcp-tunnel-setup` is the subject to enter on the Workload Identity Federation rule when Anthropic's MCP tunnel Helm chart (Claude Platform, research preview) is installed as release `mcp-tunnel` in namespace `mcp-tunnel`. It identifies `mcp-tunnel-setup`, the dedicated ServiceAccount that the chart's setup component uses in the release namespace. That name is derived from Helm's `fullname` convention, so for any other release name, confirm it before creating the rule:

```bash
helm template <release> ... | grep -A2 'kind: ServiceAccount'
```